**FactSet and MSCI connectors**

FactSet's connector in Claude for Financial Advisors brings multi-asset class content to Claude, including funds and ETFs, news, company fundamentals, analyst estimates and market data, so advisors can research the companies and securities in a client's portfolio. MSCI's connector in the same Anthropic suite brings MSCI's proprietary data and analytics, so wealth firms can assess investment options across public and private markets, monitor performance and evaluate rebalancing opportunities.